# Meeting notes: setting expectations for Claude Code transcript coverage

**Attendees.** Platform and developer tooling engineers at a Claude Enterprise organization.

**Item 1: retrieval method.** Tooling raised two OpenTelemetry-based options, Claude Code monitoring and Cowork's OpenTelemetry logging. Platform noted that each is an alternative for its own product, and that Anthropic recommends the Compliance API for retrieving session content. Decision: build on the Compliance API session endpoints.

**Item 2: which Claude Code use is captured.** Sessions on the user's machine arrive through the local session endpoints with `product_surface` set to `claude_code`, whether they ran in the terminal, Claude Desktop, or an IDE extension. Two conditions apply: the organization has the Compliance API enabled, and the user is signed in with a Claude Enterprise account.

**Item 3: known gaps.** The group wrote down the four kinds of session that the endpoints omit:

1. Claude Code authenticated with a Claude Console Developer API key, or run through a third-party cloud platform such as Amazon Bedrock, Claude Models on Google Cloud (Google managed), or Microsoft Foundry.
2. Claude Code cloud sessions outside a project in the new projects experience.
3. In organizations with HIPAA readiness enabled, local sessions from products other than Cowork and Claude Code.
4. Local sessions under zero data retention (ZDR).

**Item 4: scheduled tasks.** One engineer assumed that Claude Code cloud scheduled tasks would appear in the remote family because they run on cloud infrastructure. They count as Claude Code cloud sessions, so they are remote sessions only when they belong to a project in the new projects experience. Remote results are limited to Cowork, Claude Tag, Claude Duet, and that projects experience.

**Action.** Tooling adds the four gaps to the exporter's README.